**`availableModels` and a saved advisor**

An `availableModels` allowlist in Claude Code settings also applies to the deprecated advisor tool, which lets Claude consult a second, typically stronger model. If the allowlist excludes the model saved as the advisor, Claude Code doesn't invoke that advisor. To use the advisor in that situation, pick an allowed model with the `/advisor` command, which opens a picker when run without arguments:

```
/advisor
```